Getting from a button click to a linked account takes five pieces of back-end work in Sign in with Claude, a beta feature of Claude Platform. The account is created or linked last, in step 5, after step 4 has validated the ID token. That token comes from step 3, where the back end sends `auth.claude.com` the callback's code and the PKCE (Proof Key for Code Exchange) code verifier. Step 2 precedes the exchange and checks the callback's `state` and `iss`. Step 1 is the browser redirect carrying the code challenge. All five repeat on every click.